A firm viewer cannot change anything, and the same holds for a company set to read-only. For everyone else, a change inside Square appears as a preview and waits for the user's confirmation before it happens. That rule always applies to creating a customer or invoice, to cancelling an invoice, and to starting, changing or cancelling a subscription. These controls are described in the Claude marketplace listing for NumbersGame MCP Square, also called Numbers Game – Square.